A junior developer ran the setup command for an agent demo, closed the terminal, and now needs the identifier of the work queue it created. She also has no idea where the credential for that queue comes from.

In the webhook demos of anthropics/claude-quickstarts, Daytona among them, `ant apply .` records resource IDs in `claude-lock.json`, keyed by the file that declares each resource. From `managed-agents/self-hosted-sandboxes/webhook-demo/`, she gets the self-hosted environment's `env_...` ID this way:

```sh
jq -r '.resources["./environments/webhook-demo.yaml"].id' claude-lock.json
```

The agent's ID comes out the same way under `./agents/webhook-demo.md`. The environment key is a separate step: she mints it in the Console by opening Environments, choosing that environment, and going to Keys.